`set -g mouse on` is the tmux setting that a Claude Code notice used to say the mouse wheel needed in fullscreen. Claude Code 2.1.326 (November 16, 2026) removed that notice, because the wheel scrolls in fullscreen without the setting. The line that the removed notice named was:

```
set -g mouse on
```